**I ticked the box to remember my SSH password in Claude Desktop on Windows and now I want it gone. Where's the button?**

It's in the connection's settings:

1. In the environment picker, hover over the connection and click its gear icon.
2. Click **Edit connection…** if it appears.
3. Next to **Password saved**, click **Forget**.

On versions before Claude Desktop 18.19841.0, **Forget** can be hidden. In that case, remove the connection instead, or update Claude Desktop if the connection comes from `sshConfigs`. Removing a connection deletes its saved password unless another connection in the app has the same **SSH host** and **SSH port**.